**One-to-one DMs to Claude Tag from a connected Claude account**

A one-to-one Slack direct message (DM) to Claude Tag, which is Claude working in Slack on Team and Enterprise plans, runs on the sender's own account when that person has connected a Claude account. The work uses their personal connectors, is billed to their seat and is attributed to them. Pull requests are the exception to that attribution: the Claude GitHub App authors them from DMs too, although in a DM the app can reach only the repositories connected on that user's own account.